**The `.claude/rules/` directory**

`.claude/rules/` is a directory where Claude Code instructions can be organized into multiple files, which suits larger projects. Splitting instructions this way keeps them modular and easier for teams to maintain. A rule can also be scoped to specific file paths. A scoped rule loads into context only when Claude works with matching files, which reduces noise and saves context space.